Default mappings in the Inference hooks protocol (Claude Enterprise only) say what an AI security server should assume when a frame, the request sent for a verdict, holds something new:

| Unrecognized item | Treat as |
| --- | --- |
| `source.client` value | `null` |
| `reason` value | `null` |
| `sensitivity_labels` object `type` | `not_checked` |
| `content` object `type` | `not_sent` |

Apply the substitute and continue evaluating; an unrecognized type or field is never grounds for rejecting the request.